Priya, a market researcher, asks Claude Code to read a dozen supplier websites. Two of the servers never pick up, and each one leaves her watching a stalled terminal for close to half a minute.

The tool that does this reading is WebFetch, which Claude Code uses to retrieve web pages. Claude Code 2.1.359, released on January 5, 2027, shortened the wait: when a site doesn't accept a connection, WebFetch gives up after 10 seconds, where it previously waited up to 30.

Priya first confirms which version she has installed:

```bash
claude --version
```

If 10 seconds doesn't suit her suppliers' servers, she can set the environment variable `CLAUDE_CODE_WEBFETCH_SILENCE_MS`. Setting it replaces the 10-second limit.